**From approved plan to finished work in Claude Code**

Seeing exactly what Claude did, along with how it arrived at its conclusions, is the last stage of a planned task in Claude Code. Before that, Claude carries out the plan you reviewed and accepted, possibly pausing to check in, since the permission mode you chose governs how much oversight you have. The plan itself comes from Plan Mode, reached through Shift + Tab.